**Steps to put Claude on my Lock Screen?**

On iOS 18 and above, adding Claude for iOS to the Lock Screen takes six steps:

1. Press your Lock Screen with a tap and hold, which opens Customize Wallpaper.
2. Tap "Customize."
3. Pick "Lock Screen."
4. At the bottom are two circular slots. Click an empty area on either one.
5. Scroll through the options and add "Open Claude."
6. Finish by clicking "Done," which sits in the top right corner.

Once that is finished, you can tap and hold to open Claude for iOS from the Lock Screen.